"Using Claude Opus 5.5 as your daily driver for knowledge work," Anthropic's article of November 12, 2026, suggests four tasks to try first with Opus 5.5. One is asking for a finished spreadsheet or document rather than an outline, which the model more often than not delivers in one pass. Another is having it check a long plan, report, or deck for mistakes, such as a chart that doesn't match its source data. The third is an open research question written up as a memo, report, or deck. The fourth is visual work: prototyping an interface, building a website, or illustrating a concept.